Say you replaced a key and removed some access after upgrading self-hosted Claude Managed Agents, and you now want the previous release back. That release's files can reintroduce both the removed access and the earlier signing key, the key the server uses to sign the JWTs behind workload authorization grants (beta). The fix is to make the same changes again in those files. Timing is part of the rule: the edits come first, and starting the old release comes afterward.